**Header rules for a TLS-intercepting proxy in front of a Claude Enterprise MCP tunnel: which always apply, and which depend on the mode?**

Two rules hold whether you exempt the tunnel client from interception or inspect all connections. The forward proxy passes `anthropic-beta` unchanged in the setup component's requests to `api.anthropic.com`, and it keeps the `Authorization` header out of its logs.

One more rule applies when you inspect all connections. For the tunnel client's two relay hostnames, `elm.relay.anthropic.com` and `maple.relay.anthropic.com`, the proxy must pass the `Authorization` and `X-Relay-*` headers unchanged. In that mode, `Authorization` is both forwarded intact to the relay hostnames and excluded from logging.